**Q: I've inherited a big repository and want to know what calls a function before I change it. Can the Cognee Memory plugin for Claude Code help with that, or does it only remember conversations?**

It handles code structure too, through its cognee-code component. That component indexes a code repository into Cognee's code graph and then queries the graph deterministically. According to the plugin's marketplace listing, the queries cover callers, impact analysis, paths and endpoints, so finding what calls a function falls within its scope. The listing says to use cognee-code for structural code questions and for requests such as "index this repo". After a repository is indexed, the plugin's cognee-recall component can also search its code graph when retrieving context.